With Anthropic's hosted client identity, which needs a Claude.ai sign-in, the OAuth client identifier for an MCP server is the URL of a client-metadata document that Anthropic hosts. Claude.ai supplies that URL itself. An administrator who writes a `managedMcpServers` entry for Claude Desktop on 3P with `"mode": "hosted"` in its `oauth` object should not enter a value for the identifier, so `oauth.clientId` stays out of the configuration.